**Q: Since zero data retention and Enterprise Frontier Safeguards share a mark, I figured they share a workspace too, and that once a customer is marked I'm done. Right on both?**

Wrong on both. Zero data retention (ZDR) does use the same mark as Enterprise Frontier Safeguards (EFS), but it has its own terms and its own workspace on Claude Platform.

Marking also isn't the end of the work. Anthropic can decline or withdraw ZDR for a customer your platform marked, and the workspace for ZDR traffic might keep serving them with no error. Track the customer's status on a schedule. Because the mark is shared, you read it from `programs.efs.status` on the user profile (`Programs.Efs.Status` in C# and Go). The status doesn't show every refusal, so also stop ZDR whenever Anthropic tells you to.